Basis points express a gross margin beat or miss, written `XXbps`. A dollar amount with a percentage, `$XX (X%)`, is the format for revenue, EBITDA and operating profit. For earnings per share, both adjusted and GAAP, the difference appears as a dollars-per-share figure, `$X.XX`, with no percentage beside it. These three formats fill the Beat/(Miss) column of the results-versus-estimates table in Step 3 (Extract Key Metrics) of the earnings-analysis skill, part of the earnings-reviewer plugin in Anthropic's financial-services GitHub repository.